The 30-day retention setting for a workspace lets an organization call Claude Opus 5.6 when its Legacy ZDR arrangement doesn't cover the model. Legacy ZDR is any zero data retention arrangement other than Enterprise Frontier Safeguards ZDR. Once enabled, the setting applies to the whole workspace. Any workload that needs Legacy ZDR therefore belongs in another workspace, running on a model that doesn't require retention.